A tester at a software firm is writing cases for a Windows app that embeds Zoom calls, and she wants to know each stage the app passes through and what moves it forward. The Zoom plugin's authentication guide, in Anthropic's knowledge-work-plugins repository, models the Zoom Windows Meeting SDK as a state machine. The app starts UNINITIALIZED and becomes INITIALIZED through `InitSDK()`. Calling `CreateAuthService()` plus `SDKAuth()` moves it to AUTHENTICATING. It reaches MEETING READY when the `onAuthenticationReturn` callback delivers `AUTHRET_SUCCESS`. From there, `Join()` or `Start()` leads through JOINING to IN MEETING, a state reached when `onMeetingStatusChanged` reports `MEETING_STATUS_INMEETING`. Controllers are usable in that final state. Two of the transitions depend on callbacks arriving, so her tests need to wait for `onAuthenticationReturn` and `onMeetingStatusChanged` before checking the next state.